**Which EFS setup steps leave something behind?**

Picture a platform winding down a customer on Claude Platform. It archives the workspace, deletes the user profile, and then tries to delete Anthropic's record of the customer's encryption key. That last step isn't possible, because the key was attached and a key attach under Enterprise Frontier Safeguards (EFS) can't be undone. Buckets have a comparable turning point. Whether the customer holds it in Amazon S3 or Google Cloud Storage, the bucket became tied to the platform's organization the first time an attach succeeded.